# Annotated log: one evening with a misconfigured AWS key policy

This illustrative log comes from an organization on the Claude API with organization webhooks (beta). Three busy workspaces, A, B, and C, share a customer-managed encryption key (CMEK, an "external key" in the Admin API).

```text
18:00  key policy edited; Anthropic's access removed
18:24  external_key.failed, created_at 18:24:07.482913Z
18:26  probes A, B, C: success
19:24  probes A, B, C: cmek_key_disabled
19:40  policy restored, listing A and B only
19:42  probe A: error
19:50  validate: status success
19:51  probes A, B: success; C: cmek_key_disabled
```

**18:24.** Arrival within 30 minutes is usual when every workspace on the key sees about one Messages API request a minute; lighter traffic delays it. The `created_at` value, fractional seconds included, is Anthropic's first delivery attempt. The access was lost at 18:00.

**18:26 and 19:24.** A probe is a Messages API request sent with an API key that can act in that workspace. Success can continue for up to 1 hour after a key stops working, so the probes were repeated an hour after the event.

**19:42.** Errors can outlast a fix by a few minutes.

**19:50.** `POST /v1/organizations/external_keys/{external_key_id}/validate` returned `success`, which covers at most one workspace. A `failure` would have meant revalidating after following the `error` message if it said to try again, or troubleshooting CMEK for any other message.

**19:51.** A key management service (KMS) can refuse some workspaces and allow others. The policy omitted C, and only C's own probe showed it.

`external_key.recovered` usually comes about 30 minutes after a key works again at this traffic level. It can be missed, so the next event logged could be a second `external_key.failed`.